A developer runs a recipe app that turns a list of fridge leftovers into dinner ideas. Her prompt was written for an earlier Claude generation and says little more than "suggest a meal." After she switches to a current Claude model through the Claude API, the result doesn't match the card layout she had in mind.

The first step when migrating prompts from earlier generations to current Claude models (including Claude 4.6 and later models and Claude Haiku 4.5) is to be specific about the wanted behavior. The prompt should describe exactly what should appear in the output. She rewrites hers to spell out the card:

```text
Suggest one dinner using these leftovers. Give a title, a total cooking time, an ingredient list with quantities, and five numbered steps.
```

The new prompt names each element of the card, so the desired output is stated outright.